# Decision guide: what to ask Claude once you have a PDF form

Claude builds interactive PDF forms, which people fill out in their PDF reader, and it can keep working on them afterward. The right request depends on what you already have and what you need next.

**You have a form from Claude and want it to look different.** Describe the design or formatting change in a follow-up prompt. One example is uploading your company logo and brand colors and asking Claude to match your style guide while leaving the current layout in place.

**You have a working form and a new audience.** Ask Claude to adapt it. Claude can translate a form for global audiences, customize it for different user groups, or modify it for a specific event. For a Spanish version, the request would be to translate all labels and dropdown options and to preserve the structure and design.

**You have completed forms and need an overview.** Upload the filled-in PDFs and ask for a spreadsheet. A typical request is an Excel file with one row per attendee, columns for all form fields, and a summary tab with response distributions and totals.

**You have older static forms with no fillable fields.** Upload them and have Claude add interactive elements through batch edits.

| Starting point | What to upload | What to request |
|---|---|---|
| Form needs restyling | Logo, brand colors | Design changes |
| Responses returned | Completed forms | Excel spreadsheet |
| Static documents | Prior forms | Batch edits adding interactivity |